**List Skills on Microsoft Foundry**

On Microsoft Foundry, the Claude API's List Skills endpoint (`GET /v1/skills`) sits at the path `/anthropic/v1/skills` on the host `$ANTHROPIC_FOUNDRY_RESOURCE.services.ai.azure.com`. The request authenticates with the `api-key` header, filled from the environment variable `ANTHROPIC_FOUNDRY_API_KEY`, and also sends `anthropic-version: 2026-10-21`. It returns a paginated list of skills.

```bash
curl https://$ANTHROPIC_FOUNDRY_RESOURCE.services.ai.azure.com/anthropic/v1/skills \
    -H 'anthropic-version: 2026-10-21' \
    -H "api-key: $ANTHROPIC_FOUNDRY_API_KEY"
```